"We already have a spreadsheet of every contract. Do I have to start over for the disclosure schedule?" asks Lien, a deal paralegal whose company is being sold.

She can reuse the work. Her spreadsheet came from the `tabular-review` skill of the corporate-legal plugin in Anthropic's claude-for-legal repository, which produces one row per document and one column per data point. The same plugin has a skill called `material-contract-schedule` that builds one specific table, the disclosure schedule. It can consume the output of `tabular-review` directly, because the schedule is a filtered, reformatted view of a tabular review.

One caution carries over from `tabular-review`: every cell is a lead, not a finding, and verification is required before the table informs a rep, a schedule, or a memo. Lien's reviewers need to check the cells before `material-contract-schedule` output relies on them.